"Harden security" is the seventh and final step of the common lifecycle pattern in `build-zoom-phone-integration`, the Zoom Phone reference skill of the partner-built Zoom plugin in Anthropic's knowledge-work-plugins repository. The skill names three measures under this step for a Zoom Phone integration: origin validation, webhook signature validation and least-privilege scopes.